Notion users can connect their GitHub, pull in their repositories and run the code as part of the flow Notion offers. Eric Liu, a product manager at the company, singled out two pieces of infrastructure when discussing this kind of coding work with Anthropic: a GitHub endpoint, which he found really useful, and a sandbox, which he considers really important for coding use cases. Both belong to Claude Managed Agents, on which Notion built its External Agents feature.